An Owner of a manufacturer's Claude organization on the Enterprise plan wants her engineers to keep asking Claude questions in Slack channels shared with parts vendors, without the vendors' staff sending their own requests.

Claude Tag has a toggle for this. She goes to **Claude's access > Channels > Slack**, opens the **Advanced** tab, and turns on **Restrict to roles with Claude Tag access**. In a Slack Connect channel (one shared with another company), a vendor employee who then mentions `@Claude` to start a conversation gets a message only they can see. In an existing thread, Claude declines their request.

The toggle applies to channels and DMs alike, so members of her own workspace lose access too unless their role grants the **Claude Tag in Slack** capability. She should check her engineers' roles before turning it on.